A developer who finds a bug while calling Claude through Apple's Foundation Models framework should file it as a GitHub issue. Sending a fix as a pull request is not an open route, since pull requests from outside contributors are not accepted while the beta lasts. This policy applies to `ClaudeForFoundationModels`, the repository of the Claude for Foundation Models Swift package, which is where the issue tracker lives.